**Q: The warnings and tags in the AI Governance plugin's output clutter my drafts. Can I turn them all off?**

Most guardrails are adjustable, but not every one. When you ask to switch one off, for example "drop the citations warning" or "skip the privilege header," the `/ai-governance-legal:customize` skill in Anthropic's claude-for-legal repository tells Claude to explain what it protects against and confirm that you understand the trade-off.

Three are structural, which the skill calls load-bearing, and are not to be removed:

- The `[review]` flag mechanism, which tells you when legal judgment is needed rather than giving a confident wrong answer.
- Source attribution tags on retrieved content.
- `[verify]` tags on cited statutes and regulations.